**Q: If I ask Claude to fetch a GEO study through the bio-research plugin, I still get a say before anything big happens, right? I don't want it picking the genome and samples on its own.**

Right. The GEO/SRA acquisition workflow in the bio-research plugin's nextflow-development skill, from Anthropic's knowledge-work-plugins repository, has two decision points that belong to the user. The first comes once the study summary has been presented: you confirm the genome and the pipeline. The second comes after the samples are grouped by condition, for example treated versus control: you choose which subset of samples to download. Both decision points fall before the FASTQ download stage of the workflow.